**Downstream jobs consume a date-ordered daily series shaped like the legacy Usage and Cost API's report. What's the recipe for rebuilding it?**

With the beta Usage and Cost Analytics API, it takes four steps:

1. Request `time_bucket_width=1d` (which requires `ending_at`) and reuse the same `group_by[]`.
2. Add `order_by=time&order=asc` so days arrive chronologically.
3. Page through everything with `limit=1000`.
4. Group the rows by `starting_at` and insert zeros for days that have no rows.

```
time_bucket_width=1d&group_by[]=model&order_by=time&order=asc&limit=1000
```

Step 4 has an exception. A recent day may be absent because its data hasn't arrived, as refreshes can take up to 24 hours, so leave such days unfilled and don't record them as zero.